To judge whether a Claude model is likely to know a topic well, look for the date through which its knowledge is most extensive and dependable. Anthropic calls that date the reliable knowledge cutoff and lists it separately from the training data cutoff. In the case of Claude Mythos 5, both entries read Jan 2026.